**Q: I thought `/advisor` was terminal-only because it opens a picker. How would I set it from the desktop app or a `-p` run?**

The Claude Code `/advisor` command also works where there is no terminal picker: in non-interactive mode with `-p`, in the Agent SDK, in the desktop app, and over Remote Control. It controls the advisor, the second model that Claude consults at key moments in a task.

On those surfaces, give the command an argument. To set the advisor, pass a model:

```
/advisor opus
```

To turn it off:

```
/advisor off
```

The advisor is deprecated and turns off in January 2027.